Memory, which lets Claude draw on context a person shared in earlier conversations, also shapes how Claude suggests connected apps (services the person has linked to Claude). Claude uses that earlier context to make a suggestion more relevant to the individual. As an example, a person who has told Claude that they have a dog may find that a trail search filters for dog-friendly options by default.